**Code review: a prefilled JSON call in the Anthropic Python SDK**

Submitted code:

```python
import json
from anthropic import Anthropic

client = Anthropic()
MODEL_NAME = "claude-haiku-4-5"

message = client.messages.create(
    model=MODEL_NAME,
    max_tokens=1024,
    messages=[
        {"role": "user", "content": "Give me a JSON dict with names of famous athletes & their sports."},
        {"role": "assistant", "content": "Here is the JSON requested:\n{"},
    ],
).content[0].text

output_json = json.loads(message)
```

**The call itself is fine.** Creating `Anthropic()`, calling `client.messages.create` and reading `.content[0].text` matches the Claude Cookbook "JSON mode" recipe from March 3, 2024. Add `pip install anthropic` to the setup notes.

**The second message is a prefill.** A prefill is a partial assistant turn placed last in the list. Ending it with "{" makes Claude Haiku 4.5 skip any preamble and continue inside the JSON object, which is what the author intends.

**Blocking: the last line has a bug.** Claude Haiku 4.5 returns only its continuation, so `message` lacks the opening brace. Restore it before parsing:

```python
output_json = json.loads("{" + message[: message.rfind("}") + 1])
```

The slice also drops anything after the final "}".

**Please comment the model constant.** This request depends on `claude-haiku-4-5`, which is a legacy model and the sole one accepting prefill. Pointing it at Claude Opus 5.5, Claude Sonnet 5.5, Claude Fable 5.1 or Claude Haiku 5.5 yields a 400. A future upgrade should remove the assistant message and use structured outputs (`output_config.format` with a JSON schema) or tagged output.